**Handover memo: operating a self-hosted sandbox for Claude Managed Agents (beta)**

To the engineer taking over this deployment on the Claude API:

Our agent's sandbox, the isolated workspace where it runs commands and edits files, is on our own machines. The piece we run is called the worker. Claude itself stays on Anthropic's side and determines each next tool call; the worker performs the bash and file calls, sends the results back, and serves our custom tools.

**Why this setup exists.** The agent queries a build server that isn't publicly routable. Bash, file tools, and worker-served custom tools execute inside our network, so they can reach it. The same tools run on hosts that we configure, log, and audit, which is also what makes a self-hosted sandbox fit organizations whose agents must run under their own compliance and audit controls.

**What you now own:**

- The worker hosts, including their hardening and their network limits.
- The environment key that the worker authenticates with. (On Claude Platform on AWS and Claude Models on Google Cloud (Anthropic managed), workers use the platform's credentials instead.)
- Network reach, which follows our own network policy.
- Mounting of files and GitHub repositories.
- The sandbox lifecycle.

In a cloud environment, where Anthropic runs the sandbox, the last two items would be Anthropic's job, and there would be no hosts to operate.

**Memory stores.** The agent finds them at `/mnt/memory/`, the same path that a cloud environment uses. The mechanism differs: Anthropic mounts them in the cloud, whereas here they are downloaded to that path and the worker syncs them. On the two cloud platforms named above, only sessions in a cloud environment can use memory stores.